Jobs that require old programming languages are getting harder to fill, in Anthropic's account, because young computer science graduates have learned modern languages and cloud-native architectures. At the same time, fewer technical professionals are proficient in legacy languages and architectures, so that expertise is growing scarce. Anthropic describes both pressures under talent acquisition and retention, one of the three obstacles to digital transformation named in The Code Modernization Playbook.